**Between saving storage and turning on EFS**

Saving buckets and keys is not the last storage task for Enterprise Frontier Safeguards (EFS, beta) on Google Cloud. Anthropic checks each one, typically in about half an hour, and the platform waits for the result before it moves on to enrollment. Success shows as the status `active` on all of them. A failure names the problem, which the platform fixes before saving its settings again. The way to see these results in the Python SDK is to keep calling `client.beta.organization.providers.google.projects.data_controls.retrieve(project_number)`.